# Design note: keys, reviewers and approvals for an EFS workspace

This note records decisions to settle before a workspace uses Enterprise Frontier Safeguards (EFS, in beta) with customer-owned storage, meaning its Sealed Safety Data goes to a Google Cloud Storage bucket in our own account.

**Encryption keys.** The bucket has a key of its own. If we also attach a customer-managed key to the workspace, that attachment is permanent, and the key should be a different one from the bucket's key.

**Who reviews Safety Cases.** EFS always runs with Anthropic Human Review off. Safety Case review therefore belongs to our team, and we need to name the people who do it.

**How we verify the handover.** In the Claude Console, saving the workspace with the bucket turns Human Review off, and the change may take as long as 2 hours. We check the side panel on the Workspaces page: **Case review by** should read **My organization**. Otherwise we click **Save** again on the Data retention page, even with nothing changed. If we can't, or the value stays wrong, we contact the Anthropic account team and send no real traffic before then.

**Organization-level conditions that can stop an Admin API attach.** A policy that requires Anthropic Human Review is one reason for `workspace_policy_violation`, the code returned when organization policy refuses the request. The policy must be changed first. An organization that has a Business Associate Agreement can receive `baa_confirmation_required`. The fix for that code happens in the Claude Console: turn on EFS there and select the checkbox about protected health information.